Compaction is a beta feature of the Claude API built for long conversations. It watches the size of the input, and once the input tokens reach the compaction trigger, it summarizes the earlier part of the context automatically. The trigger defaults to 150K input tokens. The summarizing happens server-side, so the application does not have to write its own code to condense old turns.